Oskar, a freelance developer, is wary of tools that generate and ship code on his behalf. Before he tries one on a client project, he wants to see whether it has anything for looking at the code, changing it, and checking it, alongside deployment.

The CodeWords plugin for Claude, whose marketplace listing says it builds, deploys, and runs automations and websites from conversation, includes seven tools concerned with services and their implementations:

- `edit_service`
- `deploy_service`
- `validate_service`
- `view_service_code`
- `list_service_implementations`
- `set_active_implementation`
- `list_user_services`

Oskar can match names to his concerns: `view_service_code` for viewing, `edit_service` for editing, `validate_service` for validation, and `deploy_service` for deployment. The other three refer to listing a user's services, listing a service's implementations, and setting the active one. To use them, he would get CodeWords through the "Add to Claude" link on its marketplace listing.